**One approval, one held call**

Approvals in Claude Managed Agents (beta, header `managed-agents-2026-04-01`) have a reach of exactly one call when the session uses async tools, meaning tools the agent calls from scripts. Three things remain free to proceed during the wait: the agent itself, any other scripts it has running, and the remaining calls in the same script. The server can delay a call, so not every one of them is guaranteed to run right away.